Why would a log viewer show an encryption key operation from last month but none of yesterday's file uploads? A developer of a sheet-music cataloging tool hits this puzzle while looking through Google Cloud logs for Claude Models on Google Cloud (Anthropic managed).

The answer lies in how Cloud Audit Logs sorts the offering's API routes. Every route belongs to one of two types:

* **Admin Activity logs** are always on. They cover the encryption key routes, plus some other organization-level routes that the IAM permissions page doesn't list.
* **Data Access logs** are off by default. They cover most routes: messages, batches, files, skills, models, and Claude Managed Agents resources such as credential vaults.

File uploads fall in the second group, so nothing was written. Turning on Data Access logs for `claude.googleapis.com` in the project's audit log settings, with all the types selected, starts the record.